An HR generalist remembers repeating the same preferences to AI models again and again, and she doubts that writing them down once is worth the effort. Anthropic addressed this in its July 16, 2026 article "Working with Claude Fable 5 in Claude Cowork." It reported finding that Claude Fable 5 follows standing instructions more closely than earlier models and is better at using saved material when needed.

In Claude Cowork, Anthropic's agentic AI system for knowledge work, she has concrete places to put those preferences. A style rule such as "use plain, straightforward, direct language" can go in her project instructions. For a specific voice, she can have Claude read her past writing and save what it finds as a skill to call on the next time she does similar work.